**`test_streamlit_helpers.py` in the Browser Use Demo**

`test_streamlit_helpers.py` tests the helper functions behind the Streamlit interface of the Browser Use Demo in Anthropic's claude-quickstarts repository. It runs `setup_state()` with fresh and partial initialization, `get_or_create_event_loop()` with various loop states, and `authenticate()` with different providers and key states. Beyond those three functions, it covers handling of present, missing and invalid environment variables, lambda evaluation in state initialization, concurrent access and thread safety, and error recovery scenarios.